**Q: Before I run the Anthropic TypeScript SDK's ecosystem tests, do I need to dig out a real API key? My Worker project also has to put a key in a binding, so what goes there?**

No real key is needed. Each step gets `ANTHROPIC_BASE_URL`, which points to the local mock server, and `ANTHROPIC_API_KEY` in its environment, so the client needs no options:

```js
new Anthropic()
```

That key is not a credential. It is a fixed fake value that only the mock server accepts.

Code that has to name a key explicitly, such as a Worker binding or a bundler `define`, reads the same value from `ECOSYSTEM_TESTS_FAKE_KEY`. Never reference `ANTHROPIC_API_KEY` explicitly in a project.